**Q: One of my sessions failed, yet agent view filed it under `Completed`. Doesn't that group mean success?**

It doesn't. The group headers in Claude Code's agent view aren't the same thing as session states. `Completed` gathers finished, failed and stopped sessions in one place, so a row being there doesn't tell you the task worked.

`Ready for review` is similar: a session moves there when it has an open pull request that needs review or whose checks are failing.

The ordering puts sessions that need you first, with `Ready for review` and `Needs input` above `Working` and `Completed`. Agent view, opened with `claude agents`, is in research preview and its layout may change.